**Q: I turned on "Run directly on this Mac" in Claude Science, so I assumed code runs with no restrictions. Why do I keep seeing `Operation not permitted`?**

Code is still restricted in that mode. In Claude Science (beta), both **Run directly on this Mac** and remote control run code inside a sandbox. To help protect your Mac, the sandbox blocks some of the file names that Mac apps use. A clone, an install, or a workflow that touches one of those names can fail with `Operation not permitted`. Typical cases are `git clone` reaching a Mac app inside a repository, `pip` failing on a package such as PySide6, and Snakemake failing. The fix depends on the case: for the clone, ask Claude to get the rest of the repository without the app.